Some permission prompts in Claude Code can be settled by a script. Anthropic's examples include approving frequently run test commands, refusing writes to production configuration files, letting reads on chosen directories pass without a prompt, and rejecting commands that fit a dangerous pattern. The script runs just before the dialog would be shown and picks one of three outcomes: allow, deny, or put the question to the user anyway. The hook event behind this is PermissionRequest.